A platform engineer runs many Zoom bots at once. After an outage they all try to return at the same moment, and on later attempts the doubling waits grow longer than she would like.

The Zoom plugin's Meeting SDK bot guide for Linux offers three alternatives to plain exponential backoff:

```cpp
// Linear backoff
int delay_ms = config.reconnect_base_delay_ms * reconnectionAttempt;

// Capped exponential backoff (max 30s)
int delay_ms = std::min(
    config.reconnect_base_delay_ms * (1 << (reconnectionAttempt - 1)),
    30000  // Cap at 30s
);

// Jittered backoff
int base_delay = config.reconnect_base_delay_ms * (1 << (reconnectionAttempt - 1));
int jitter = rand() % 1000;
int delay_ms = base_delay + jitter;
```

Linear backoff multiplies the base delay by the attempt number. The capped version uses `std::min` to hold the wait at 30000 ms, or 30 seconds. Jittered backoff adds `rand() % 1000` milliseconds of random delay to avoid a thundering herd, the crowd of simultaneous retries she saw.